**Pruning old reasoning on Claude Fable 5.2: where does "oldest" start once the history holds a compaction block? And do two back-to-back thinking blocks in one turn count separately?**

Start with the first thinking block after the compaction block; that is where a trim from the front begins. Adjacent thinking blocks inside a single turn count as one block.

Both answers come from the Claude API's preserved-thinking check, which verifies each replayed `thinking` block's `signature` against the conversation that produced it. On Claude Fable 5.2 and the other models with preserved thinking, the blocks you keep must be one unbroken window of the originals. You may drop a run from the front (oldest first), a run from the back, or both. No other removal pattern is accepted.